An e-commerce shopping assistant sits behind a gateway that chooses a model for each request. The developer notices that consecutive turns sometimes come from different models, and she considers resetting the chat whenever that happens.

A reset isn't the right response. Models can change without application code asking: a router, a fallback after a refusal, or a server-side fallback can each do it, and another provider's model can take a turn. In these cases the app should keep sending the whole conversation to the Claude API.

Preserved thinking, which determines which returned thinking blocks a model can use on models such as Claude Sonnet 5.5, drops unusable blocks for that request without an error or a charge. Two cases need extra handling. A turn holding a `fallback` block has its own rule for which blocks to leave out, and any switch can pick a model that doesn't accept system messages.